**When a forked Claude Code skill is missing a tool**

A step in a Claude Code skill may call for a tool that its subagent doesn't have. For a skill using `context: fork`, one reason is background execution: background subagents work with fewer tools, and the exemption granted to conversation forks isn't extended to a skill's subagent, which is an ordinary agent type. The full set of tools is retained by adding `background: false` to the skill's frontmatter.